**Glossary: preserved thinking terms for Claude API conversations that change over time**

**Model check.** The first test that the Claude API applies to a replayed `thinking` block: whether the model now reading it reads blocks from the model that produced it.

**Prefix check.** The second test: whether the conversation before the block is unchanged. Changing the request's `model` field is not an edit and does not fail this check.

**`model_binding_mismatch`.** The model check's finding when a conversation lands on a model that cannot read its earlier thinking, as happens with a downgrade, a route to a cheaper model or a fallback. No `pattern` value and no header accompany it.

**Switch-triggered edit.** A real change to the history that arrives together with a model switch. Typical cases are a system prompt or tool list re-rendered at the switch and still in place afterwards, such as a banner announcing the fallback or a prompt that depends on which model answered last. These breaks appear as `system_rerendered`, `tool_set_changed`, `tool_schema_changed` or `predecessor_missing`.

**Append-only form.** A way of making a change by adding to the history instead of rewriting it. Some changes have none unless a newer beta supplies it, and two betas do: on-demand compaction (`compact-2026-09-04`) and tool definitions inside a message (`inline-tools-2026-09-15`).

**Kept turns.** The turns that remain after on-demand compaction. Under the beta's append-only form their thinking stays valid. That form exists on the Claude API, Claude Platform on AWS, Google Cloud Vertex AI, Microsoft Foundry and Claude in Amazon Bedrock (`bedrock-mantle`), with a different set of models on each platform.

**Measure and decide; freeze and replay.** The two ways of handling those changes where the relevant beta is not available.